**No route outranks another when Claude's Slack settings change**

Someone edits a channel's instructions for Claude in Slack in the morning. At noon a colleague changes them in claude.ai, and in the evening a scheduled job sends new instructions through the API. The evening value applies, simply because it came last. Had the order been reversed, the Slack edit would hold. This is the behavior of Claude Tag settings, which Claude Enterprise organizations can also manage with the beta Claude Tag API: the most recent change applies, wherever it started.